**Design note: the default branch in the pull request review crew**

The pull request review crew (`pr-review-crew` in anthropics/claude-quickstarts) returns to the repository's default branch at several points in its GitHub Actions setup.

Configuration is the first. Enforce mode is switched on in `crew.toml` on the default branch, by setting `mode = "enforce"` and listing GitHub logins under `reviewers`. Enforce mode also needs `.github/` and `tools/pr-crew/` listed in `CODEOWNERS`, with "Require review from Code Owners" turned on, so that a change to the workflow or to the crew needs its owners.

Stacked pull requests are the second. A pull request into another branch is compared with that branch, which limits the crew's view to the pull request's own change. The branch below supplies only that comparison. The crew still takes `crew.toml`, its rules files and its protected paths from the default branch.

The merge queue is the third. GitHub asks for required checks again on the queue's own commit, and the crew's queue job answers for `review-crew / people`, the check that counts approvals. That job checks out the default branch and nothing else. It has no model key, and none of the pull request's code runs in it.

The hard gate is the fourth. It is an optional workflow, `gate.yml`, that moves the check to your own GitHub App. Its queue job does the queue's work with that App, running after the queue job's run and from the default branch. The queue's branch holds the pull request's code, and this arrangement keeps the App's key from ever reaching it.